An administrator at a software consultancy had established that PingOne sent usernames when creating Claude seats but sent email addresses at sign-in. Consultants were locked out, and he needed the repair steps.

Both mappings must point to the same attribute. In PingOne he opens Connections → Applications → [Claude app] and then Attribute Mappings. For SCIM provisioning, he maps `emails[primary].value` to PingOne's Email Address attribute. For SAML or OIDC single sign-on, he maps the `email` attribute or claim to Email Address as well, then saves. Claude matches logins to provisioned seats on an exact email string, so a shared source removes the mismatch. Existing records won't change through an incremental sync; a full provisioning cycle has to follow. These steps are for Claude Enterprise plans and Console organizations using SCIM provisioning.